The cloud administrator at a theater-ticketing company grants permissions only when someone lists them precisely. A developer has to say what the seating-question agents require in order to run models on Amazon Bedrock.

The agents live on a self-hosted Claude Managed Agents server with `inference.provider` set to `bedrock`. First, the models that the agents use must be enabled in the AWS account. Second, the AWS identity that the server signs its calls with needs both of these permissions on the models and inference profiles in use:

* `bedrock:InvokeModel`
* `bedrock:InvokeModelWithResponseStream`

Inference profiles belong in the request because the server puts `us.anthropic.` before each model ID by default, and the result names a cross-region inference profile. The developer should also ask for `bedrock:ListFoundationModels` and `bedrock:ListInferenceProfiles` on resource `*`, unless `inference.list_models` is set to `false`.